**Claude's format for `_meta.ui.domain`**

`_meta.ui.domain` is the sandbox origin for an MCP App, the interactive UI that an MCP server renders in a conversation. For Claude, the value is the first 32 hex characters of the SHA-256 of your MCP server URL, followed by `.claudemcpcontent.com`. The server URL `https://example.com/mcp` gives:

```text
c3d80a4ed901ee05b21755a88273b4a4.claudemcpcontent.com
```

This format applies to Claude, and other hosts that support MCP Apps define their own.